**Q: In the Anthropic TypeScript SDK repo, I can tell generated code from hand-written code by the header comment or the folder it's in, right?**

Neither is a reliable guide to a given line. The CLAUDE.md in anthropics/anthropic-sdk-typescript explains that most of the repository is generated from the OpenAPI spec, with hand-written code on top. Generated files carry no marker comment, and hand-written methods, imports, and whole blocks sit inside many of them. A file's location therefore doesn't tell you who owns a line.

This belongs to the rules headed "Rules every generated repository shares." The guide says those rules don't depend on the language and that the SDKs for this API in other languages carry the same text.